**I'm drafting the email our support team sends when a customer's requests return 402 `linked_organization_spend_limit_reached`. What should it ask for?**

Address it to someone holding the Admin or Billing role at the customer. In linked billing (Claude Platform OAuth, beta), the Claude API response doesn't reveal which limit was reached, so ask them to review three places in the Claude Console:

- **Linked platforms:** your app's page holds their spend cap for your app, which they can set or raise. A cap set there replaces their default cap for all linked platforms.
- **Spend limits:** they can raise their organization's monthly spend limit here.
- **Billing page:** this shows the credit balance and lets them buy credits.